**Turning a Zoom authorization code into tokens**

Once a Zoom App holds an authorization code, it still needs tokens. Getting them requires four parameters: `grant_type=authorization_code`, the `code` itself, the app's `redirect_uri`, and `code_verifier`, which is the PKCE (Proof Key for Code Exchange) verifier. The app also identifies itself with the header `Authorization: Basic base64(CLIENT_ID:CLIENT_SECRET)`. It sends all of this with `POST https://zoom.us/oauth/token`, which the Zoom Apps SDK OAuth reference in the partner-built Zoom plugin for Claude names the token exchange endpoint.